**Safe to verify a fix immediately with the posture endpoint?**

*Plan: an admin switches on directory sync (SCIM), and seconds later my script calls the Compliance API Security posture endpoint and alerts if `directory_sync_enabled` still has `current_value` "Off". It evaluates at request time, so that works, right?*

It can raise false alarms. The endpoint, `GET /v1/compliance/organizations/{organization_id}/security_posture`, does evaluate each security control when called, but a change made within the last few minutes might not be reflected in what it returns. An "Off" seconds after the edit therefore doesn't prove that the edit failed. Have the script check again later before it alerts anyone. A fresh `evaluated_at` tells you only when the evaluation ran, not that a very recent change was picked up.